**Q: Before our team adds Granted to Claude, I'd like to know exactly what it exposes. How many tools come with it, and what are they called?**

The Granted plugin for Claude, a grant-discovery plugin in the Claude marketplace, provides five tools. Its listing names them in this order:

- `search_grants`
- `get_grant`
- `search_funders`
- `get_funder`
- `get_past_winners`

Two of the names begin with `search_` and three begin with `get_`. Grants and funders each appear in a pair of names, one for searching and one for getting, while `get_past_winners` stands alone. The same listing describes the plugin's uses as searching grant opportunities, researching US foundations and analyzing federal award records.